**An empty Content capture selection**

An empty Content capture selection tells Cowork monitoring (Team and Enterprise plans) to put no content in OpenTelemetry events. If the organization's settings show the checkboxes, go to Organization settings > Data and privacy, clear every Content capture checkbox and save. If the organization has no saved selection, click the Save with none selected button instead. New chats, and new Cowork sessions that follow the checkboxes, then carry no content. Chats and sessions that already started can carry content for longer.